"auxi" is the name of the skill included in the Auxi plugin in the Claude marketplace. Its stated job is to operate PowerPoint through auxi, and it lists four kinds of work on slides and decks: editing, formatting, checking and brand-checking. The skill ships alongside the auxi connector, and most of the tools it directs Claude to need the auxi add-in running in PowerPoint.